**So I've got a device registered in Zoom Phone and I want to hook something up to it, then maybe detach it again later. Which calls am I looking for?**

You want the device's `extensions` sub-path in the Zoom Phone API. The Phone reference in the Zoom plugin of Anthropic's knowledge-work-plugins repository describes the thing being attached as an entity. A POST assigns an entity to the device (`addExtensionsToADevice`), and a DELETE that adds the extension ID to the path unassigns the entity from the device (`deleteExtensionFromADevice`).

```
POST   https://api.zoom.us/v2/phone/devices/{deviceId}/extensions
DELETE https://api.zoom.us/v2/phone/devices/{deviceId}/extensions/{extensionId}
```

The assign path needs only `{deviceId}`, while the unassign path needs both `{deviceId}` and `{extensionId}`.